**The Claude for Open Source Program**

Anthropic runs the Claude for Open Source Program as a thank-you to the open-source contributors who, in its words, "keep the ecosystem running." The benefit is 6 months of Claude Max 20x, a Claude subscription plan, at no cost. Contributors receive it by applying.

The program names five kinds of people who should apply: maintainers and library authors, core contributors, active contributors, community builders, and maintainers of critical infrastructure. The list is not closed. Anthropic encourages anyone who doesn't quite fit, but who maintains something the ecosystem quietly depends on, to apply anyway and tell it about the project.

The first category, maintainers and library authors, covers people whose packages others build on. Any one of three measures places a person in it: 500 or more dependent repos (repositories that rely on the package), 100 or more dependent packages, or 200,000 or more combined monthly downloads across any registry. The registries given as examples are npm, PyPI, crates.io and RubyGems, and similar ones count too.

The free period has a fixed length. When the 6 months are over, the complimentary subscription ends, and Anthropic sends an email before that happens. What follows depends on the account's earlier state. A participant who had a paid plan sees it resume at the prior plan and rate unless they cancel. Any other account returns to the free plan.